In Anthropic's customer-managed encryption keys (CMEK), the term compartment ID means the UUID that each workspace receives from Anthropic for encryption. An AWS KMS key policy can use these UUIDs to name workspaces. A compartment ID should not be confused with the workspace ID, which is a different value and begins with `wrkspc_`.